Working with the text documents inside a Claude Managed Agents (beta) memory store, the container that persists across sessions, comes down to five requests on two paths. Listing documents and adding a new one need only the store, so they are a `GET` (ListMemories) and a `POST` (CreateMemory) to `/v1/memory_stores/{memory_store_id}/memories`. Reading, changing and removing need a specific document, so they go to `/v1/memory_stores/{memory_store_id}/memories/{memory_id}` as `GET` (GetMemory), `POST` (UpdateMemory) and `DELETE` (DeleteMemory). Each document is called a memory, and this group of operations is the Memories API.